**Header checklist for an EFS request wrapper**

*Writing the shared HTTP wrapper for our Claude API calls. What does it need to attach for customers we've onboarded to Enterprise Frontier Safeguards (EFS)? Anything it should block?*

Attach the customer's user profile ID, the ID of the profile that Anthropic approved for EFS, in this header:

```
anthropic-user-profile-id: <the customer's user profile ID>
```

The wrapper sets it on every request made for that customer, not only the first. It also has to send each request through the right workspace, which depends on who the request is for. As for blocking, protected health information must never be sent to a workspace with EFS on.